**Our plugin's hook has always used `${user_config.webhook_url}` right in its shell command and it worked fine. After updating Claude Code it refuses to run. Did something change, or did I break it?**

The behavior changed. Before v2.1.207, Claude Code took the value of a `${user_config.KEY}` plugin option and substituted it into the shell command. That applied to plugin hooks, monitors, and MCP `headersHelper` commands alike, which is why your hook ran on older builds.

From v2.1.207 on, Claude Code refuses to start a component whose command would hand that substituted string to a shell, since a value holding `$(...)`, backticks, or `;` would run as code. For a hook, you can add an `args` array so it runs in exec form, with no shell involved, or read the `$CLAUDE_PLUGIN_OPTION_<KEY>` environment variable in the script.